**Q: Once a trial is running, when do adverse events get checked, and how long does the site keep following one? I'm reading a draft from Anthropic's clinical-trial-protocol skill.**

The skill, part of the healthcare plugin in anthropics/healthcare, has adverse events (AEs) assessed at each study visit per the Schedule of Activities. The investigator elicits them by asking "Have you had any health problems since your last visit?", participants may volunteer symptoms, and participants are instructed to report new symptoms immediately between visits.

Each AE is followed until resolution, stabilization or a determination that it is unlikely to resolve. AEs ongoing at study completion are followed until resolution or for at least 30 days after the last dose. Serious adverse events are followed until resolution or stabilization.